**Two mistakes when accumulating a resumed Claude stream**

One mistake is sharing a single set of block buffers across all responses of a turn, so that the first block of one response collides with the first block of the next. The other is dropping deltas marked `"replayed": true` (output already returned before the pause), which cuts the start off the block: "An index speeds up" becomes "ex speeds up". In the Resumable Messages beta, each response's blocks are built on their own and from every delta, because `index` starts at 0 in each streamed response.

```json
{"type": "content_block_delta", "index": 0, "replayed": true, "delta": {"type": "text_delta", "text": "An ind"}}
{"type": "content_block_delta", "index": 0, "replayed": false, "delta": {"type": "text_delta", "text": "ex speeds up"}}
```